A freight-tracking company is writing its first timed agent job, an hourly check on delayed shipments. Its own client program answers the agent's tool calls. The developer is copying fields from an older draft and wants to know whether anything should be switched on for a new setup.

For a new scheduled deployment in Claude Managed Agents, the recommended setting is `async_tools`. A scheduled deployment creates a session on each cron firing, and setting this field to `{"type": "enabled"}` gives each run's session async tools. In Python it is an argument to `client.beta.deployments.create`:

```python
async_tools={"type": "enabled"},
```

Async tools change how a client answers calls, so the developer should review the program that replies to the agent when turning the setting on. Deployments require the `managed-agents-2026-04-01` beta header, which the SDK sets automatically for `client.beta.deployments.*` calls.